Before asking for a forecast, a business-development manager has written up his request and a page of notes on the program, and he wonders which of his material the first step will actually look at. In Anthropic's Clinical Trial Forecast skill, the forecast_scope.md prompt has Claude read three files when it writes the project configuration:

- `question.md`: his request, verbatim. It names the trial and may say what counts as success, which decision the forecast informs, or where to look.
- `raw/ctgov/{{focal_nct}}.json`: the registry record of the trial being forecast.
- `intake/notes/background.md`, if it exists: background he supplied.

His notes belong in the third file. Claude is told to treat that background as confidential unless it is plainly public, such as a press release or a publication. The background file is optional, and the step runs without it.